**Which region does a Bedrock client use when several are set?**

An explicit argument wins over the environment, and the environment wins over the profile. That is how version 1 of the Anthropic Python SDK picks the AWS region for `AnthropicBedrock` and `AsyncAnthropicBedrock`. A value in `aws_region=` is used first; without it, `AWS_REGION` / `AWS_DEFAULT_REGION` apply; failing those, the SDK reads the boto3 session configured for `aws_profile`, an argument that earlier versions disregarded for region lookup. With no region anywhere, construction fails with `ValueError`.

```python
client = AnthropicBedrock(aws_profile=...)  # profile region used if no aws_region= and no env variable
```